Earnings analysis, due-diligence workflows, and financial research agents can be grounded in primary sources, with citations pointing to them. For SEC filings, the Claude Platform tool that helps with this grounding is the web search tool. An update on May 18, 2026, made the SEC filing data in its results richer.